Sofia already has a simulated iPad booted on her Mac when she starts working with Claude on a note-taking app. She wonders whether she has to shut it down first, and whether Claude's simulated devices are hidden somewhere apart from Apple's tools.

Neither is the case with Claude Code Desktop, whose iOS Simulator pane is in public beta on macOS and streams a simulated device beside the conversation. Claude can install the app on a device that Sofia booted earlier, so her iPad can stay running. Visibility works in the other direction as well: a device that Claude boots also shows up in Apple's Simulator app, or in Device Hub if she is on Xcode 27.